Message Batches and message threads fall outside zero data retention (ZDR) on Claude Platform. That stays true when they are combined with Resumable Messages, the Messages API beta on select models that lets a long response pause and finish in a later request. Resumable Messages are themselves ZDR eligible, subject to each model's own data retention requirements, but threads and batches are ineligible either way.